Sticky notes cover the whiteboard at a container leasing company, where a developer is sorting requests about the firm's Claude Enterprise organization. One says "keep each team's prompts within its assigned project." Another says "show which projects were active last spring." She needs a rule for matching each note to a tool.

The rule is timing. If a request must be stopped before it reaches the model, it belongs to Inference hooks: Anthropic sends each governed prompt to an AI security server, an HTTPS service that the organization or its security vendor operates, and a `deny` verdict keeps the request away from the model. If the goal is to audit what already occurred, it belongs to the Compliance API, which retrieves records after the fact.

The project restriction therefore goes to Inference hooks, and the spring question to the Compliance API. Inference hooks are available only to Claude Enterprise organizations.